`month-end-prep`, `invoice-chase` and `tax-season-organizer` are skills in Anthropic's Small Business plugin whose connected paths each require a ledger (MYOB, NetSuite, QuickBooks, Xero or Zoho Books). Without connectors they fall back to statement/CSV uploads, an accounts receivable (AR) CSV in with drafted reminders out, and CSV/document upload, respectively; the tax math in `tax-season-organizer` is US-only. `ap-processor` needs a ledger plus Mail (Gmail or Microsoft 365) and falls back to PDF/photo bill upload with entries exported. `cash-flow-snapshot` needs a ledger or a payments connector (PayPal, Square or Stripe) and falls back to CSV upload.